A platform team lead notices that most of an incident goes to digging: opening old tickets, scrolling through past builds, and reading code to find where the fault lives. He wants evidence that an AI agent can shorten that search.

One figure comes from Anthropic's Carvana case study. On Carvana's wholesale platform team, Claude Tag, Anthropic's AI agent for Slack, reduced the time required to reach an answer by 65%. It did so by reviewing tickets, build history, and code that an engineer previously would have searched more manually. The figure applies to that team's issue and alert triage. During a two-week test in the team's intake and alert channels, Claude Tag had read-only access to the same resources an on-call engineer would typically consult.